**Some of my images are online and others exist only as files on my laptop. Does the Claude API handle both kinds?**

Yes. Both travel in an image block shaped `{ type: "image", source: {...} }`, and the `source` object says where the picture comes from.

For an image at a web address, use a URL source. For bytes sent inside the request itself, such as a local file, use a base64 source with `media_type` and `data`:

```typescript
// Online image
{ type: "image", source: { type: "url", url: "https://example.com/image.png" } }

// Local file, where imageData is the base64-encoded file content
{ type: "image", source: { type: "base64", media_type: "image/png", data: imageData } }
```

In the TypeScript SDK, either block goes into the `content` array of a user message passed to `client.messages.create`.